Is there a way to build with Claude in which Anthropic hosts the runtime, and not only supplies the agent loop and tool execution? There is, and it sits at the far end of the range from the Messages API, which gives the developer the most control. On this path the agent loop, tool execution, and runtime are all hosted by Anthropic, so the developer offloads more than on any other path. Its name is Claude Managed Agents.